No paid placements and no sponsored answers appear in conversations with Claude, according to Anthropic. The company made this statement while adding consumer apps such as Instacart, Booking.com and Uber as services that users can connect, and it extended the commitment into the future with the words "Claude is ad-free and will stay that way." The statement appeared in the April 23, 2026 post "New connectors in Claude for everyday life."